About 1,200 rendered words is what a 3-page cap amounts to in practice. When a draft needs cutting, the overview and the tier sections are tightened first, and the closing parts (Flexible Grouping, Why this works, Next Steps) are touched only after that. These limits and this order of cuts apply to the document with `id: teacher_plan`, the ELA teacher plan that Claude writes under the `k12-lesson-differentiation` skill in Anthropic's anthropics/k12-teacher-skills repository.